`client.messages.create` is the TypeScript call that puts a question to Claude about a file uploaded with the Files API. The user message holds a `text` block with the instruction and a `document` block with the file reference. `title` and `citations` sit on the document block at the same level as `source`. `client` is an `Anthropic` instance, and `uploaded` came from `client.files.upload` (SDK 0.119.0 or later).

```typescript
const response = await client.messages.create({
  model: "claude-opus-5-6",
  max_tokens: 16000,
  messages: [
    {
      role: "user",
      content: [
        { type: "text", text: "Summarize the key findings in this report." },
        {
          type: "document",
          source: { type: "file", file_id: uploaded.id },
          title: "Q4 Report",
          citations: { enabled: true },
        },
      ],
    },
  ],
});
```